**Planning Claude Tag access to an internal server**

Before asking Claude to reach an internal server from an Anthropic-hosted environment, check its address, protocol and port. A private network address is out of reach, a non-HTTP protocol like SSH is too, and HTTPS works on port 443 alone. No choice of host or port values changes this for the allow entry, the kind of Bundle domain entry that lets matching requests through. Allow entries are created with the Claude Tag API, which is in beta and available only to Claude Enterprise organizations.